The `version` key is optional when a Claude Managed Agents session references its agent, and leaving it out always selects the agent's latest version. That default is identical for all three forms of the `agent` parameter: the string ID, the `{"type": "agent"}` object and the `{"type": "agent_with_overrides"}` object. The third form, which changes configuration for one session, also accepts `version`, and then applies its overrides on top of that specific agent version. In Python:

```python
session = client.beta.sessions.create(
    agent={
        "type": "agent_with_overrides",
        "id": agent.id,
        "version": 3,
        "system": None,
    },
    environment_id=environment_id,
)
```

Here the session starts from version 3 with the system prompt cleared.